# Decision guide: keeping Claude Desktop on your organization's accounts

Two tools restrict which accounts can be used in Claude Desktop. System policies are open to administrators on Team and Enterprise plans. Organization settings (beta) are for Enterprise owners, need Claude Desktop 4.29.0 or later, and require no mobile device management (MDM) tool unless you need what an MDM key adds.

**You are on Enterprise and have no MDM.** Go to Organization settings > Organization and access, and under "Security" turn on "Limit Claude Desktop to allowed organizations (shadow IT)". The trigger is a member signing in to your organization on a computer. From the next time the app opens, that computer blocks personal accounts and organizations you haven't allowed. Expect two limits: the block lapses if a member doesn't use your organization there for 30 days, and anyone using the computer can remove it.

**The block must exist before the first sign-in.** Deploy the policy key `forceLoginOrgUUID` through MDM. Its default is null. Once it is set, login fails for any authenticated account that doesn't belong to a listed organization.

**One organization or several?**

| Tool | One organization | Several organizations |
|---|---|---|
| `forceLoginOrgUUID` | A single UUID string, which also pre-selects that organization at login | An array of UUIDs; any listed organization is accepted and none is pre-selected |
| Shadow IT setting | Turn it on in that organization | Set the same list of allowed organizations in each organization |

For several organizations, the `forceLoginOrgUUID` array is JSON text saved as a single string value, and the app reads it at launch.